**Q: mcp-server-fhir keeps answering `binary_not_extracted` for scanned PDFs and images. How do I get the contents out?**

Use `save_document_for_extraction(doc_ref_id)`. This mcp-server-fhir tool writes the binary attachment to a file that the server chooses in the temp directory, with mode 0600, and returns the path. That path goes to the `doc-extract` skill in Anthropic's `healthcare` plugin, which includes OCR. The caller is responsible for deleting the file afterward.

Expect a prompt, because the tool writes a local file and lacks the `readOnlyHint` annotation. It accepts any content type. An unknown type gets a temp-file extension that is either sniffed from the file's magic bytes or derived from the subtype, and the extractor decides what to do with it.